**Q: What security principles is Managed Agents built on, and do they depend on who hosts it?**

Anthropic says it designed Claude Managed Agents around four principles:

1. The brain and the hands are split: the harness that calls Claude is separate from the sandbox where the agent's code runs.
2. Credentials stay out of the sandbox.
3. Network access can be limited.
4. Every session leaves a full record.

The principles do not depend on the hosting model. According to Anthropic's November 2026 announcement of self-hosted Managed Agents, they apply in all three arrangements: when Anthropic hosts everything, when the customer hosts just the sandbox, and when the customer hosts the whole service.